Suppose a developer on Claude Platform has run evaluations on Claude Opus 5.6, raised the effort, and still sees results below target. The model to move to in that case is also the one meant for hard reasoning problems and agentic work over a long horizon. It charges $8 for each million input tokens and $40 for each million output tokens. This most capable Claude model is Claude Fable 5.2, with the ID `claude-fable-5-2`.